Maintaining consistency across related codebases and identifying documentation gaps before they turned into support issues were the forward-looking goals at the close of one Anthropic customer case study. For the first goal, multi-repository documentation orchestration was being built; for the second, proactive documentation intelligence was still being explored. The company pursuing both at that time was Mintlify, the developer documentation platform that uses Claude.